Questions about how a specific connector works, and requests to connect something to SingleStore, fall to one skill in the official SingleStore plugin for Claude Code. The thing being connected can be an app, a driver, an ORM, a framework or a tool. The skill for these cases is `singlestore-integrations`, which sits in the plugin beside `singlestore-cloud-deploy` and `singlestore-knowledge`.